`client.organization.rate_limits.list(group_type="batch")` in the Anthropic Python SDK lists only the batch category of a Claude organization's rate limits. The optional `group_type` query parameter works on the workspace list endpoint of the Rate Limits API as well as the organization one. Iterating over the result fetches further pages automatically. Every entry offers `entry.group.type`, `entry.models`, and `entry.limits`, and each limit has `limit.type` and `limit.value`. The client needs Admin API credentials, which it reads from `ANTHROPIC_API_KEY`.

```python
import anthropic

client = anthropic.Anthropic()

for entry in client.organization.rate_limits.list(group_type="batch"):
    print(entry.group.type, entry.models)
    for limit in entry.limits:
        print(f"  {limit.type}: {limit.value}")
```